Pratham's Anytime Testing Machine, a practice assessment system that uses Claude, produces student feedback in two languages together. Sravana Chandra, Pratham's AI Lead, reported: "Given Claude's linguistic capabilities, it was readily able to handle feedback generation in a mix of Hindi and English, using English terms where relevant (such as for scientific terms) while keeping most of the text in Hindi."